Claude Opus 4.8 leads the Opus 4 series in capability on Claude Platform. It is highly autonomous and strong on long-horizon agentic work, knowledge work and memory, traits it shares with the older Claude Opus 4.7, which has a 1M context window and is also strong on vision. Opus 4.8's writing is clearer and warmer. Its 1M context window comes at standard API pricing, with no long-context premium.